An IT administrator at a school district has looked up a staff role through Terraform and asks what she will actually get back. The `anthropic_rbac_role_permissions` data source in the public-beta Anthropic Terraform provider returns a read-only list called `items`. Every entry has two parts: `action`, a string naming the action that the permission grants on the resource, and `resource`, an object describing what the permission applies to.

```hcl
data "anthropic_rbac_role_permissions" "staff" {
  rbac_role_id = var.rbac_role_id
}

output "staff_permissions" {
  value = data.anthropic_rbac_role_permissions.staff.items
}
```

She needs to read the two parts together, because the vocabulary of `action` follows the kind of resource. An `organization` grant might say `chat`, for example, while a `connector_tool` grant says `use` or `always_allow`.